To keep track of every contact with a clinic client, whether it came in or went out by phone, email, text, letter or in-person meeting, the Claude for Law School Clinics plugin keeps a separate running log for each case. That log is a file named `log.md`, stored in a folder of its own per case. All of these case folders live under `client-comms/` in the `legal-clinic` plugin of Anthropic's anthropics/claude-for-legal repository on GitHub.